The internal settings screen at a sports-league scheduling company shows a checkbox for each kind of alert Anthropic can send. An operator cleared all the boxes and saved, yet alerts kept arriving, and the boxes were ticked again on reload.

The screen sent an empty `enabled_events` array. For an organization webhook endpoint (beta, Claude API), an update with an empty list clears nothing, and the endpoint holds on to the event types it already had. The screen needs a separate off switch. Sending this body to `POST /v1/organizations/webhooks/{webhook_endpoint_id}` stops deliveries:

```json
{"state": "disabled"}
```

`DELETE /v1/organizations/webhooks/{webhook_endpoint_id}` stops them by removing the endpoint. Both requests need the `anthropic-beta: webhooks-2026-10-07` header. Events skipped while an endpoint is disabled aren't sent later.